**Code review: uploading a product manual with every question**

The change under review moves a customer support app to the Files API, which stores files for Claude API requests and identifies each by a file ID. The app uses the Anthropic Python SDK and previously sent a long manual as base64 with each question.

```python
def ask(question):
    with open("manual.pdf", "rb") as f:
        uploaded = client.files.upload(
            file=("manual.pdf", f, "application/pdf"),
        )
    ...  # build and send the request with uploaded.id
```

**Comment 1.** The choice of feature is right: the manual is identical in every request and only the question changes. The upload call is also correct, with its tuple of name, file object and format, and `uploaded.id` is where the ID is found.

**Comment 2.** The upload sits inside `ask()`, so the whole PDF is still transmitted for each question. Upload once and reuse the ID:

```python
import anthropic

client = anthropic.Anthropic()

with open("manual.pdf", "rb") as f:
    uploaded = client.files.upload(
        file=("manual.pdf", f, "application/pdf"),
    )
file_id = uploaded.id


def ask(question):
    content = [
        {"type": "document", "source": {"type": "file", "file_id": file_id}},
        {"type": "text", "text": question},
    ]
    return client.messages.create(
        model="claude-opus-5-5",
        max_tokens=4096,
        messages=[{"role": "user", "content": content}],
    )
```

Each call now pairs a document block, which names the stored manual, with a text block holding the question.

**Comment 3.** The change description promises lower token costs. Please remove that line. Requests with a file ID are smaller, reach the API faster and stay under its request size limit, but the manual still counts as input tokens in every request.